The dcf-model skill in Anthropic's anthropics/financial-services repository sets a pattern for free cash flow (FCF) formulas in which percentages come from a consolidation column, whose INDEX formulas pull from the selected scenario block. D&A and CapEx are revenue times a percentage, the change in net working capital (Δ NWC) is the change in revenue times the NWC percentage, and unlevered FCF is NOPAT + D&A − CapEx − Δ NWC. Claude is told to confirm scenario block row locations and set up the consolidation columns before writing any of them.

```
D&A            =E29*$E$21
CapEx          =E29*$E$22
Δ NWC          =(E29-D29)*$E$23
Unlevered FCF  =E57+E58-E60-E62
```